Teams that want one entry point in front of their internal APIs can run a service that stands between Claude and those APIs. The service checks Claude's signed token, works out which permissions the agent gets, and passes the request on with credentials the team keeps itself. The repository `github.com/anthropics/claude-tag-wif-gateway-sample` contains a sample to start from. In Claude Tag's Federated agent access, this arrangement is the Gateway connection type.